**Recovering when the API no longer accepts a beta value**

A beta header value configured for a Claude Managed Agents agent in Terraform may at some point stop being accepted by the API. The documented fix has two parts. First, edit the `betas` list on the `anthropic_beta_agent` resource, the list of values the Anthropic Terraform provider adds to the `anthropic-beta` header, so that it is correct. Second, apply the change with `terraform apply -refresh=false`.